A technology analyst is drafting a briefing on why access control for AI tools is changing, and she wants a figure showing how quickly agents are becoming able to work unattended.

Anthropic's post on agent identity in Claude Tag offered one. It stated that the length of a task an AI agent can reliably complete on its own had been doubling roughly every four months. The figure is approximate, it concerns tasks completed reliably and without help, and she should attribute it to Anthropic's post.

The post used the figure to explain growing agent autonomy, one of its two reasons why letting an agent act with a single user's permissions doesn't suit Claude Tag, the product that puts Claude in shared team channels. Agent identity, the alternative it describes, gives Claude its own accounts, set up by an admin and tied to the workspace.